**SSO profile for Claude Code on Amazon Bedrock**

An SSO profile signs you in through IAM Identity Center in your browser and provides temporary credentials for Claude Code on Amazon Bedrock. Use this method if you access your AWS account through IAM Identity Center. In Bash or Zsh, sign in and set `AWS_PROFILE`, replacing `your-profile-name` with your profile's name:

```bash
aws sso login --profile=your-profile-name

export AWS_PROFILE=your-profile-name
```